Authorizing a connector in Claude for M365 leaves a client registration and access and refresh tokens on the device, tied to the connector's address rather than to one user, so anyone reaching the same store shares them. If the authorization happened while signed in to an organization that manages the add-in from the Enterprise Admin Console, the entry carries the organization and account IDs and is used only when that account is signed in to that organization. Either kind of entry lives in the IndexedDB database `claude-mcp-gateways`.